# Four Org Health Benchmarks Compared

The org-planning skill belongs to the human-resources plugin in the `anthropics/knowledge-work-plugins` GitHub repository. Defined in `human-resources/skills/org-planning/SKILL.md`, it handles headcount planning, org design and team structure optimization, and it supplies four benchmarks for a healthy organization. In them, span of control means the number of direct reports under a manager, and IC stands for individual contributor, a person who does not manage others.

| Metric | Healthy Range | Warning Sign |
|---|---|---|
| Span of control | 5-8 direct reports | < 3 or > 12 |
| Management layers | 4-6 for 500 people | Too many = slow decisions |
| IC-to-manager ratio | 6:1 to 10:1 | < 4:1 = top-heavy |
| Team size | 5-9 people | < 4 = lonely, > 12 = hard to manage |

Two of the metrics carry warnings at both ends. Span of control is a concern below 3 or above 12 direct reports. Team size shares the upper limit of 12, beyond which the skill calls a team hard to manage, but its lower limit is different: a team of fewer than 4 is described as lonely.

The other two warn in one direction only. An IC-to-manager ratio under 4:1 marks the organization as top-heavy. For management layers, the skill attaches no number to its warning and says only that too many layers mean slow decisions. The 4-6 range for layers is stated for an organization of 500 people.